**Q: How does the On-Call Kit keep count of the helpful-diagnosis streak during shadowing?**

Anthropic's On-Call Kit accumulates it in `eval/shadow-log.md`, an append-only log with one row per graded diagnosis. The columns are:

```
| date | incident | grade | streak | grader | one line |
```

Rule 8 of the kit's `CLAUDE.md` instructs Claude to append the row without asking when a grading session concludes. The streak column makes the decision to leave the shadow period, when diagnoses post to a review channel while humans respond as normal, "a lookup, not an argument." A ⚠️ (Partially correct) counts as helpful and continues the streak. A ❌ (Wrong) or 🚫 (Harmful) resets it, and that row must carry the proposed playbook diff or a link to it.